A support lead reading an incident thread at 2am has no time for paragraphs and wants to know where the verdict is. In Anthropic's "Ship Your First Managed Agent" workshop, found in the anthropics/cwc-workshops repository, the `incident-triage-runbook` skill fixes both its place and its form. The agent ends its reply with a single line:

> **Root cause:** `<sha>` — one sentence on the mechanism.

Here `<sha>` stands for the commit SHA of the deploy that caused the incident. Not every incident comes from a deploy, and the runbook allows for that: if the cause was something else, the component or upstream dependency takes the place of the SHA. Its examples are `db-primary` and `stripe-api`. The explanation of the mechanism stays at one sentence either way, so the support lead can skip to the bottom line of the reply.